A finance lead at a small architecture studio is happy for staff to try Claude in Slack, but $50 a head is more than he wants to spend on people who haven't connected a Claude account.

In Claude Tag, the **Default spend limit** controls this. It's set at `claude.ai/admin-settings/usage/claude-tag` and applies to each channel that has no limit of its own. The same figure also caps one-to-one DMs from Slack members without a Claude account, which otherwise stop at $50 of usage per member. When the default is below $50, each such member's DMs stop at that amount, so a default of $20 ends each person's organization-billed DMs at $20. When it's 0, none of these DMs bill to the organization.

Before lowering it, he should remember that the new amount also becomes the limit for every channel without its own.